The `-tunnel-domain` flag is what Anthropic's MCP tunnel Helm chart (Claude Platform research preview) injects from the Secret when `setup.enabled` is true. Manual provisioning, where `setup.enabled` is false, uses the required `gateway.config.tunnel_domain` value instead. To obtain it, create the tunnel in the Claude Console, get the tunnel token there, and record the domain shown on the tunnel's detail page.

```yaml
gateway:
  config:
    tunnel_domain: YOUR_TUNNEL_DOMAIN_HERE
```